A help-desk technician gets tickets from a pilot group: coding sessions in Claude Desktop will not start after an update, and the message names a settings file. Those laptops had a typo in that file for months without anyone noticing. The company uses a third-party (3P) deployment.

This was a breaking change in Claude Desktop v1.46388.1, released 2026-09-04. Claude Code began refusing to start, and naming the source, when a device's `managed-settings.json` file, a drop-in, the device-management plist, or the Windows policy registry value cannot be parsed. Previously, sessions ran without those settings, which is how the typo went unseen.

Sessions on an affected device will not start until the named file or value is fixed or removed. Before rolling this version out further, administrators should check that these sources parse on managed devices.